A developer wiring up alerts for flagged activity in the Enterprise Frontier Safeguards beta might look for a push event to subscribe to, and none exists. The cases that Anthropic sends for your review are expected to be rare, and they come without webhooks. Something on your side has to check for them: a monitor on your storage bucket, or a job that polls the Safety Cases API (beta, available on select platforms).